One failure may need nothing more than another attempt. If risk detection on a self-hosted Claude Managed Agents server shows "Last check didn't finish" or "Failed", perhaps because the server shut down mid-check, let the next check run or click **Run check**. A second failure deserves investigation. Make sure that the provider's requirements are satisfied and that `claude-haiku-5-5` is callable with the server's inference credential. To see what the provider answered, read `status` in the server log lines that contain `call failed`.